**What did MCP gain by making a task something you attach to any request?**

Consistency and room to grow, according to SEP-1686, the Model Context Protocol proposal created 2025-10-20. The underlying need is deferred result retrieval: sending a request and collecting its result later. A tool-only design left that need unmet for the other MCP request types. With a task primitive that augments any request, a single pattern applies uniformly across the protocol.

The authors rated extensibility as even more important. The same foundation can reach future protocol messages and features such as subtasks, which in their view made it a better building block as the protocol evolves. SEP-1686 describes the experimental feature as accepted, and the current specification is the authority on present requirements.